A puzzle-generation studio lets game designers pick a Claude model from a dropdown. The developer wants to list only models that can reason through a puzzle's solution before replying.

That ability is thinking on Claude Platform, which lets Claude work through a problem ahead of its answer. These model IDs support it:

- Fable: `claude-fable-5-2`, `claude-fable-5-1`, `claude-fable-5`
- Mythos: `claude-mythos-5-2`, `claude-mythos-5-1`, `claude-mythos-5`, `claude-mythos-preview`
- Opus: `claude-opus-5-6`, `claude-opus-5-5`, `claude-opus-5`, `claude-opus-4-8`, `claude-opus-4-7`, `claude-opus-4-6`, `claude-opus-4-5-20251101`
- Sonnet: `claude-sonnet-5-6`, `claude-sonnet-5-5`, `claude-sonnet-5`, `claude-sonnet-4-6`
- Haiku: `claude-haiku-5-5`, `claude-haiku-4-5-20251001`

Any of these twenty can go in the dropdown. Two IDs carry date suffixes, `claude-opus-4-5-20251101` and `claude-haiku-4-5-20251001`. In the Messages API, `thinking: {"type": "disabled"}` turns thinking off only on models that accept that value, which matters if the studio adds an off switch.